**Why a permission callback sees only some tool calls**

A developer using the TypeScript Agent SDK may notice that a custom permission function is skipped for many tool calls. That is by design. Anything approved automatically, whether through `allowedTools`, an allow rule or the `permissionMode` setting, proceeds without invoking the function, which runs only where the permission flow would end in a prompt. Some actions are auto-approved by no mode, and an allow rule cannot clear those in advance. The `query()` option that carries this function is `canUseTool`.